**Is the Cyber Verification Program covered by AWS's EFS setup steps?**

*If I follow AWS's guide for Enterprise Frontier Safeguards on Bedrock from top to bottom, can I consider us ready for the Cyber Verification Program too?*

Treat it as a separate check. To use the Cyber Verification Program with Enterprise Frontier Safeguards (EFS) on Amazon Bedrock, look up what the program needs on that platform, and read the requirements for Bedrock specifically. AWS's setup guide is your reference for setting up EFS itself, along with storage, keys and Safety Cases. EFS on Bedrock is still a beta in which some controls and data retention can differ from Anthropic's EFS guide, so take questions about those differences to AWS.